**As a support lead I'm setting reminders for my team. What timing does Anthropic's /draft-response skill suggest after a customer meeting, or after we've had to give someone bad news?**

For post-meeting action items, the `/draft-response` skill in the customer-support plugin sets two touchpoints: send the notes within 24 hours, then check again at the deadline. After delivering bad news, it recommends following up 1 week later to check on the impact and on the customer's sentiment. General check-ins have no fixed interval in the skill's follow-up cadence and are done as needed for ongoing issues.